`tool_info.tool_type` carries the versioned type of an Anthropic-defined tool in Inference hooks tool call frames, a Claude Enterprise feature. Compare the whole string; extracting a name or date from it is the wrong approach. Its neighbor `tool_info.toolset_name` names the server or group a tool belongs to and isn't a stable identifier. For a `tool_use` block `block` in Python:

```python
is_web_search = block["tool_info"].get("tool_type") == "web_search_20250305"
```